Kofi's monitoring tool at a fintech startup logs "message does not exist" whenever a lookup for an Anthropic message comes back as 404. A teammate insists that one of those IDs is real, and Kofi suspects his log line is claiming too much.

He is right to doubt it. His tool calls Get Review Notice, `GET /v1/compliance/review/notices/{notice_id}`, in the beta Compliance API of the Claude API, which reads one review notice (a message from Anthropic to an organization about its review cases or the organization overall). On this endpoint, a notice that the API key can't list returns the same 404 as a notice that doesn't exist. The response gives no way to separate the two cases.

A more accurate log line is "notice not found or not listable with this key". An Admin API key with the `read:compliance_review_cases` scope can call the endpoint.